**I was looking at the GitHub CLI Health Check plugin and saw it runs in two places. I assume one is the real check and the second is just left over from an older setup?**

No, the duplication is deliberate. The plugin's listing in the Claude marketplace describes the two paths as "redundant on purpose so either path catches a failure in the other." One path is a Claude Code cloud Routine, which has native access to `gh`, the GitHub CLI. The other is a Cowork scheduled task that goes through Desktop Commander and uses the `gh` on the Mac host. The daily health check therefore runs against two different `gh` environments, and the coverage goes in both directions: the Routine can catch a failure in the Cowork task, and the Cowork task can catch a failure in the Routine.